To withdraw an invitation sent to the wrong address, an administrator first needs its ID. The Claude Admin API supplies it in a listing that covers three kinds of invites, namely pending, accepted, and expired ones, each shown with an email and a status. In Python that listing comes from `client.organization.invites.list(limit=10)`, and the chosen ID is then passed to `client.organization.invites.delete`.

```python
client = anthropic.Anthropic()

for invite in client.organization.invites.list(limit=10):
    print(invite.id, invite.email, invite.status)

deleted_invite = client.organization.invites.delete("invite_015gWxHNr6h6TdRPZTmuCGnn")
print(deleted_invite.id)
```